Holding a steady frame rate requires subtracting the time spent on a frame from the time allowed for it. The Zoom plugin's Send Raw Video example (Zoom Video SDK, Windows) allows `1000 / m_fps` milliseconds per frame, measures the elapsed time with `std::chrono::steady_clock`, and skips the sleep if nothing is left.

```cpp
auto sleepTime = frameInterval - elapsed;
if (sleepTime.count() > 0) {
    std::this_thread::sleep_for(sleepTime);
}
```

This repeats under the condition `m_sending && m_sender`, meaning the sending flag is set and the sender pointer is non-null, inside the method `VideoSource::SendLoop`.